Daily contact until resolution is the recommended rhythm for a critical open support issue, whereas a standard open issue calls for a follow-up every 2-3 days. A question left unanswered warrants another message after 2-3 business days. These timings come from the follow-up cadence table in `/draft-response`, the response-drafting skill of the customer-support plugin in Anthropic's knowledge-work-plugins GitHub repository.